**Q: Am I right that taking a member out of a workspace through the Claude API is simply a DELETE on the same path I'd use to fetch that member?**

Yes. Among the Claude API's beta organization endpoints, Delete Workspace Member pairs the DELETE method with the member path that holds both the workspace ID and the user ID:

```
DELETE /v1/organizations/workspaces/{workspace_id}/members/{user_id}
```

Get Workspace Member sends GET to that exact path, and Update Workspace Member sends POST to it, so three operations share one URL and differ only by method. Of the five Workspace Members endpoints (List, Create, Get, Update and Delete), Delete Workspace Member is the only one that uses DELETE.